**Which tools does the Unstructured Transform plugin expose? I want the exact names.**

Unstructured Transform, listed in the Claude marketplace on claude.com, provides six tools:

```
check_job_status
get_job_results
request_file_upload_url
start_extraction_job
start_transform_job
suggest_extraction_schema_for_file
```

Four of the six names contain "job," which matches how the plugin operates: work is submitted as an asynchronous job. Two of those begin with `start_`, namely `start_extraction_job` and `start_transform_job`, and the other two are `check_job_status` and `get_job_results`. The remaining pair, `request_file_upload_url` and `suggest_extraction_schema_for_file`, have "file" in their names.